An accounting-software vendor gets a token after a firm links its Claude organization. An engineer assumes it acts as that firm everywhere and tries it on assorted Claude API endpoints, some of which turn it away.

On a Claude Platform OAuth (beta) `billing:attribution` connection, identity and billing are separate. The access token authenticates as the vendor's own app, specifically as the app's operator service account. It runs in the app's default workspace, which the API calls the app's `connection_token_workspace_id` setting.

The customer enters through billing. A request made with the token on `/v1/messages` or `/v1/chat/completions` at `https://api.anthropic.com` is billed to that connection's customer. To charge a given firm for a Claude call, the vendor sends it with the access token from that firm's connection.

The refusals are also by design: the token works only on a documented list of endpoints, and every other endpoint refuses it.